`disabled` is the `thinking` type that switches off adaptive thinking, the mode in which Claude chooses for each request whether and how long to reason. It is sent in a Claude Messages API request, where adaptive thinking is otherwise on by default. Only models that accept this value can be switched off with it, so support has to be confirmed for the model being called.

```json
{
  "thinking": {"type": "disabled"}
}
```